# Design note: large output on screen and in the context window of Claude Code

Very large output meets two separate limits in Claude Code, and they call for different responses.

The first limit belongs to the terminal display. When a Markdown table has more than 200 rows, Claude Code draws rows 1 to 200 and then a line of the form `… N more rows not shown`. Nothing is lost: the conversation holds the whole table, and `/copy` copies all of its rows. If the table is too big to read in a terminal, ask Claude to write it to a file. Versions before v2.1.208 had no such cap. They rendered every row, so resuming a session with a very large table in it could stall during the re-render.

The second limit is the context window, the space that the conversation occupies. A large file or tool output can fill it again immediately after automatic compaction has succeeded. When that happens several times running, Claude Code reports `Autocompact is thrashing: the context refilled to the limit...`.

Several remedies for that error reduce what sits in the context. You can ask Claude to read a specific function or line range and leave the rest of the file alone. You can give `/compact` a focus that drops the large output:

```text
/compact keep only the plan and the diff
```

A subagent can take over the large-file work in a context window of its own. If the earlier conversation has served its purpose, `/clear` is also an option.